**A real typing effect for a recipe assistant**

Kofi runs the backend for a recipe assistant. His front-end colleague faked a typewriter animation: the app waits for the whole answer and then reveals it slowly. Cooks still face a blank screen first.

Response streaming in the Claude API produces the effect from the actual generation. Claude sends the reply in small text chunks, and Kofi's server can forward those chunks to the client application as they arrive. Users see the response build up word by word.

With the Claude Python SDK, the forwarding belongs inside the loop over `stream.text_stream`, which yields only text. The variables `client`, `model` and `messages` are his SDK client, model name and conversation:

```python
with client.messages.stream(
    model=model,
    max_tokens=1000,
    messages=messages
) as stream:
    for text in stream.text_stream:
        # Send each chunk to your client
        pass
```